`autoMode.hard_deny`, `autoMode.soft_deny`, and `autoMode.allow` are three Claude Code settings fields that add to the built-in rules of the auto mode classifier, which reviews tool calls in place of routine prompts. Each is an array of prose descriptions read as natural-language rules.

* `hard_deny`: actions to block even when the user asks for them
* `soft_deny`: destructive actions that user intent can clear
* `allow`: exceptions to soft block rules

Include `"$defaults"` in any list you set. Hard blocks based on tool patterns, which run before the classifier, belong in `permissions.deny`.